# Runbook: keeping an LLM gateway working for Claude Code

An LLM gateway sits between Claude Code and the model provider. After rollout, three kinds of change can leave it out of date, and each produces its own symptom.

| Trigger | What you see if the gateway falls behind | Response |
| :- | :- | :- |
| A Claude Code release adds `anthropic-beta` values or request body fields | `400` responses in the gateway log once developers update | Pass `anthropic-*` headers and request bodies through verbatim, and try each new release against the gateway before developers get it |
| A new Claude model becomes available | Developers who pick it get a `Switched to` notice, or an error such as `There's an issue with the selected model` | Add the model name to the gateway's routing configuration and run the routing check again |
| Credentials expire or are due for rotation | Every developer's requests begin failing with an upstream `401` | Rotate the gateway's provider credential on its own schedule |

**New models.** Routing isn't always the only edit. Organizations that distribute `ANTHROPIC_MODEL` or the default-model variables also need to update their managed settings.

**Developer keys.** These are separate from the provider credential and rotate at the gateway. An `apiKeyHelper`, the command that fetches each developer's key, handles per-developer rotation, so settings don't have to be redistributed.

**Rate limits.** Claude Code automatically retries temporary `429` responses and other transient failures. Include those retries when you size the limit for each key.